**Is my charting package going to be there?**

*Hi! I'm writing my first Agent Skill, meant for the Claude API, and its script imports a charting library I love. How can I tell ahead of time whether the import will work? Worst case I install it at the top of the script, I suppose.*

Look it up in the code execution tool documentation, which lists the available packages. Skills used through the Messages API run in that tool's container, so its list is the one that counts.

Your fallback won't work, though. On the Claude API a Skill can use pre-installed packages only, and it cannot install new ones during execution. If the library isn't listed, rewrite the script around a package that is.